**Q: I've seen plenty of production CAD models whose dimensions don't really drive the geometry. I'd expect `design-space-explore` in claude-for-manufacturing to test for that up front rather than after building variants. Is that how it's specified?**

Yes. The variant manifest contract in Anthropic's claude-for-manufacturing plugin names a real production model not being properly parametric as the single biggest practical risk in `design-space-explore`. It says the check must run before generation, not after.

The outcome goes in the manifest header's optional `parametric_check` object, which has four fields: `ran`, `driving_parameters`, `requested_not_driving` and `external_references_present`. The contract illustrates it like this:

```yaml
parametric_check:
  ran: true
  driving_parameters: ["wall_thickness", "rib_count", "fillet_radius"]
  requested_not_driving: ["hole_pattern"]
  external_references_present: true
```